**Counting the judge's tokens along with the app's**

When a model grades the outputs of a Claude app, each eval case spends tokens twice: once for the app's input and output, and again for what the judging model reads and writes. A cost estimate sums all of these from the pilot run's rows, using measured values, and leaves out the judge part only when no model does the grading. The resulting figure is tokens per case, and it is shown with its spread as `min / median / max` rather than as just an average.